# Worked Example: A Long Report That Is Still Cut Off

A Ruby job asks `claude-sonnet-5-6` for a long report through the Anthropic Ruby SDK. The client uses `BetaAutoResumeMiddleware`, a beta middleware that sends follow-up requests to finish a turn that stops early. The client allows three resumes, and this call asks for more:

```ruby
client = Anthropic::Client.new(middleware: [Anthropic::BetaAutoResumeMiddleware.new(max_resumes: 3)])

message = client.beta.messages.create(
  model: "claude-sonnet-5-6",
  max_tokens: 1024,
  messages: [{role: :user, content: "Write a detailed report on famous numbers."}],
  request_options: {middleware: [Anthropic::BetaAutoResumeMiddleware.new(max_resumes: 6)]}
)
```

The instance added last applies, so this call gets up to six resumes. A `should_resume` option could be passed as well, or alone, and it would be called each time to decide. Passing `resumption: {type: :disabled}` would turn resuming off for the call.

The `max_tokens` value limits each request, not the full turn, and `timeout` works the same way. Its default is 10 minutes, unless the request is a stream that has started, and a request that reaches it is not resumed. A job with long turns should raise it.

The report can still come back unfinished. A turn that reaches the resume limit is returned as it is, and the API declines to resume some requests, for example one with a small `max_tokens`. In that situation the block that was cut off sits in `incomplete_content` and is absent from `content`. Code that uses structured outputs sees a side effect: `parsed_output` reads only `content`, so it is `nil` for an answer that is still cut off, unless a complete text block comes just before it. If one of the resuming requests fails, the call raises that request's error.